# Version reference: saved keys and idle sessions in Claude Desktop on 3P

Several behaviors of Claude Desktop on third-party (3P) depend on the installed version. The retention keys (`chatSessionRetentionDays`, `taskSessionRetentionDays`, `codeSessionRetentionDays`) delete sessions after a period without activity, and versions differ in what they treat as activity and as a task.

| Version | Behavior |
| - | - |
| 3.1623.0 until 6.28899.2 | When a user turns a connector or tool on or off, the app can keep all of that user's idle chats and tasks for one more period. |
| Earlier than 4.29.0 | After a rollback, the app sends the encrypted text of a saved API key as the key, and the provider refuses it. The user enters the key again in the in-app configuration window and restarts the app. |
| Earlier than 6.28899.2 | Renaming or pinning a chat or task without sending a message keeps that one chat or task for one more period. |
| 6.28899.2 and later | Neither toggling a connector or tool nor renaming or pinning without a message counts as activity. |
| Earlier than 6.28899.6 | An imported Code session whose last activity is older than the period can be deleted soon after the import. |
| 20.3155.0 and later | With Unified Claude on, devices that can't run Claude's virtual machine are among the devices where a home-screen conversation is a task. |
| 20.10192.0 and later | With Unified Claude on, Windows devices with the legacy `.exe` install are among them too. |

The last two rows extend one rule: with Unified Claude on, a conversation started from the home screen is a task on every device that can run tasks. `taskSessionRetentionDays` is the key that covers such a conversation.